**Why a destination that never names a workspace can still match it**

A telemetry destination in the Claude API does not have to list a workspace explicitly to count as covering it. One whose `workspaces.type` is `all` qualifies, and so does one whose `exclude` list leaves the workspace out. The third route is the explicit one, where the destination's `include` list contains the workspace. These three conditions define matching for the `workspace_ids[]` query parameter on the beta List Telemetry Destinations endpoint, `GET /v1/organizations/telemetry_destinations`.